Skill scanning can be enabled from inside Claude Desktop on third-party (3P) itself, through the in-app configuration window, and this route needs a relaunch of the app before the check for malicious skills begins. Open **Capabilities**, turn on the scanning switch, and confirm with **Apply Changes**. The label depends on the version: releases older than Claude Desktop 20.10192.0 show **Scan user-created skills**, and 20.10192.0 or later shows **Skill and plugin security scanning**.